The grader in Claude Managed Agents (beta) is the component that evaluates work during an outcome, which is a session goal defined by a rubric of criteria. It is separate from the agent and has an independent context window. The grader scores each iteration against your rubric, then feeds the gaps back to the agent criterion by criterion so that the next revision can address them.